**Q: I've run sales teams for years. I heard that a sales leader at Anthropic scores about 4,000 accounts overnight with Claude Cowork. Is that accurate, and what else does he use it for?**

That is accurate. Travis Bryant, Head of US Mid-Market GTM (go-to-market) at Anthropic, described using Claude Cowork to run a 4,000-account book. One of his uses is an overnight territory scoring that covers the 4,000 accounts. According to Anthropic's article on his work, "How an Anthropic sales leader uses Claude Cowork to run a 4,000-account book," that scoring used to take cross-functional teams hundreds of hours. Bryant also described two other uses of Claude Cowork: preparing customer briefs and pulling weekly forecasts.